# How to collect OAuth values for Zoom RTMS from Zoom Marketplace

These steps follow `skills/rtms/references/environment-variables.md`, a reference file in the RTMS skill of the partner-built Zoom plugin for Claude (GitHub repository anthropics/knowledge-work-plugins). That file lists the standard `.env` keys and the optional connection-tuning variables for Zoom RTMS. The steps cover the keys that an OAuth deployment draws on.

**1. Copy the client credentials.** In Zoom Marketplace, open the OAuth app credentials and take the values for `ZOOM_CLIENT_ID` and `ZOOM_CLIENT_SECRET`. The reference marks both as required in OAuth mode, where they are used for RTMS subscription and authentication in Meetings/Webinars mode.

**2. Add the account ID if the mode is Server-to-Server OAuth.** This mode, abbreviated S2S OAuth, requires `ZOOM_ACCOUNT_ID` for account-level RTMS token grants. Look for it under the Server-to-Server OAuth app credentials in Zoom Marketplace.

**3. Fetch the secret token if events will be validated.** Go to Event Subscriptions -> Secret Token in Zoom Marketplace. The value is used for event signature verification, and the reference lists two names for it, `ZOOM_SECRET_TOKEN` or `WEBHOOK_SECRET_TOKEN`. It is required when validating events.

**4. Write the `.env` file.** The values are left blank here:

```bash
# Required in OAuth mode
ZOOM_CLIENT_ID=
ZOOM_CLIENT_SECRET=

# Required in S2S OAuth mode
ZOOM_ACCOUNT_ID=

# Required when validating events (or WEBHOOK_SECRET_TOKEN)
ZOOM_SECRET_TOKEN=
```